**Two filters between the SDK and your log output**

A log message from the Anthropic TypeScript SDK passes two filters before a custom logger displays it. The SDK decides which messages to send, and the logging library then applies a threshold of its own. With pino that threshold starts at `"info"`, so debug output stays hidden until it is changed:

```typescript
import pino from "pino";

const logger = pino({ level: "debug" });
const client = new Anthropic({
  logger: logger.child({ name: "Anthropic" }),
  logLevel: "debug"
});
```

Expect message text only from pino, without headers or bodies. The two settings are pino's `level` and the SDK's `logLevel`.